**Did the agent run a shell command during this turn?**

Expanding a turn in an OpenTelemetry trace of a Claude Managed Agents session reveals the steps the agent took. Model requests show up as `anthropic.model_request` spans, and outcome evaluations get their own spans. Tools that the API runs get spans too, though the tool span reference lists cases that are exceptions. To answer the question, look among the children of `anthropic.session.turn` for one whose `gen_ai.tool.name` is `bash`. Its span is `anthropic.tool_use bash`.